**Q: With a long list of gaps in the tres-recon-gaps dashboard, I believe I can narrow it to negative gaps on one platform and see the count change as I go. True? And how do I get out of a popup?**

True. The dashboard of the tres-recon-gaps skill (TRES Finance plugin for Claude Code) filters by text search, by direction (All/Positive/Negative) and by platform, with the platform options auto-populated. All filters update the "X items" count pill in the toolbar in real time. For the popups, which are the plug and auto-fill modals, there are two ways out: pressing ESC closes any open modal, and so does clicking the overlay outside it.